At the insurance company where Noor works, staff reach their AWS accounts through IAM Identity Center, and she has no access key of her own. She wants to run Claude Code on Amazon Bedrock and was about to ask an administrator to create a key for her.

An SSO profile is the method for anyone who accesses an AWS account through IAM Identity Center. It signs her in through the browser and provides temporary credentials. If no such profile exists yet, `aws configure sso` creates one and prompts for the SSO start URL and SSO region. She then signs in and sets `AWS_PROFILE`, replacing `your-profile-name` with her profile's name (Bash or Zsh shown):

```bash
aws sso login --profile=your-profile-name

export AWS_PROFILE=your-profile-name
```

Claude Code requests role credentials from the region in the profile's `sso_region`, which can differ from her Amazon Bedrock region.